**Runs 4 minutes 45 seconds apart in a Claude Code session**

A five-minute prompt cache would already have expired by the time a run started exactly five minutes after the last one. For that reason, Claude Code starts each run of an every-five-minutes session task 15 seconds sooner, giving a spacing of 4 minutes 45 seconds, and adds none of the jitter delay that other recurring tasks get. The behavior belongs to tasks written `*/5 * * * *`, which is the expression that `/loop 5m` produces.